Containers for a real-estate listing agent start and then quit immediately. No tool call ever runs, and the error message mentions the environment key. The obvious patch is to add that key to the container.

On self-hosted Claude Managed Agents (beta), that patch is wrong. The environment key opens every session in the environment and belongs outside the sandbox. The worker, the process that runs a session, exits with this error when it has neither a usable work item secret (the credential Anthropic issues for the session) nor an environment key. A worker too old to run on the secret alone fails identically.

Two checks find the cause. First, confirm the worker's version: at least `ant` CLI 1.32.0 (1.33.0 for memory stores), Python SDK 1.5.0, TypeScript SDK 0.125.0 or Go SDK 1.72.0. Second, confirm that the secret reaches the sandbox, for example as `ANTHROPIC_WORK_SECRET`.